The `compact-2026-09-04` header, when left off, fails differently at each stage of Claude API on-demand compaction (beta). On the request that asks for the summary, the 400 message says the `compaction` parameter `requires anthropic-beta: compact-2026-09-04`. On a later request that carries the summary block, the 400 is a validation error saying `compaction` is not one of the expected content block types, and the header goes unmentioned. In Python, add this argument to every such `client.beta.messages.create` call:

```python
betas=["compact-2026-09-04"],
```